**When an organization's claude.ai setting halts plugin sync**

Plugins enabled for your claude.ai account can stop syncing to Claude Code without any change on your own machine. Besides setting `syncClaudeAiPlugins` to `false` in managed settings, your organization can end syncing from claude.ai itself. It does so by switching off the setting named **Plugins and skills**, so that setting is worth asking about when syncing stops.